A research assistant app saves working notes to a slow network drive before the agent compacts its conversation. Its developer, Aiko, wants compaction held back if the save hangs.

The Claude Agent SDK covers this with two options on a hook matcher. Hooks are callbacks that run on agent events, and `timeout` limits them in seconds; when it's omitted, Claude Code applies the event's default timeout. A callback that exceeds its timeout follows the hook timeout rules. With `onFailure: "block"` set, a timeout also blocks the `PreCompact` and `Elicitation` events. The option requires TypeScript Agent SDK v0.3.317 or later, or Python Agent SDK v0.2.177 or later, where it's `on_failure="block"`. With `saveNotes` as her own callback:

```typescript
import type { Options } from "@anthropic-ai/claude-agent-sdk";

const options: Options = {
  hooks: {
    PreCompact: [{ hooks: [saveNotes], timeout: 20, onFailure: "block" }]
  }
};
```